**Worked Example: Choosing a Travel Data Plan with the Saily Plugin**

Suppose a traveller is preparing for a trip abroad and wants mobile data on arrival. The traveller has added Saily, a plugin listed in the Claude marketplace. Saily is an eSIM store whose travel data plans span 190+ countries, and AI agents reach it through the Saily MCP (Model Context Protocol) server. The steps below follow the capabilities that the Saily listing describes.

1. **Browse.** The traveller names a destination. Because the server lets agents browse plans by country, the agent can search for the plans offered there.
2. **Compare.** The traveller asks how the options differ. The agent can set the plans side by side on price and on data allowance, the two points of comparison that the listing names.
3. **Start checkout.** Once the traveller has picked a plan, the agent can create a checkout session for it.
4. **Finish the purchase.** One possibility is that the agent completes the purchase with Shared Payment Tokens (SPT), which work via Stripe's agentic commerce infrastructure. The alternative is that the traveller is redirected to the Saily website and completes checkout there directly.

In this example the agent's part runs from finding and comparing plans to helping with the eSIM purchase, and the purchase can end either with the agent or with the traveller on Saily's site.